A `BetaTunnelCertificate` object in an example 200 response of the Claude API's List Tunnel Certificates endpoint has seven fields: `id`, `archived_at`, `created_at`, `expires_at`, `fingerprint`, `tunnel_id` and `type`. The `type` value is `"tunnel_certificate"`. The endpoint belongs to the Tunnels API, a research preview that requires the `anthropic-beta: mcp-tunnels-2026-06-22` header and may change without a deprecation period.

```json
{
  "id": "id",
  "archived_at": "2019-12-27T18:11:19.117Z",
  "created_at": "2019-12-27T18:11:19.117Z",
  "expires_at": "2019-12-27T18:11:19.117Z",
  "fingerprint": "fingerprint",
  "tunnel_id": "tunnel_id",
  "type": "tunnel_certificate"
}
```